The tool helpers of the Anthropic TypeScript SDK create and run tools for Claude's Messages API. A tool's input can be described in either of two formats, a Zod schema or a JSON Schema. Running the tools is the job of the beta method `client.beta.messages.toolRunner()`, which routes the model's generated inputs to the right tool and sends the result back to the model.

```typescript
// weatherTool is a tool defined with the SDK's tool helpers
const finalMessage = await client.beta.messages.toolRunner({
  model: "claude-opus-5-6",
  max_tokens: 1000,
  messages: [{ role: "user", content: "What is the weather in San Francisco?" }],
  tools: [weatherTool]
});
```